A tools developer is building a coding assistant with a dropdown for the model and a toggle for how freely the agent may act. Her prototype ends the session and starts a new one whenever the user touches either control.

The Claude Agent SDK can make both changes in a running session, provided it was started with streaming input, where one session receives a series of messages. `setModel()` (TypeScript) or `set_model()` (Python) switches the model. `setPermissionMode()` or `set_permission_mode()` switches the permission mode, which controls what the agent can do without approval. In TypeScript, the setters are methods on the object that `query()` returns. In Python, they are methods on `ClaudeSDKClient`, because Python's `query()` returns a plain iterator without control methods. After a model switch, the next request recomputes the full conversation uncached.